**The resumed text got glued onto my first block. What went wrong?**

*So, funny bug: after a resume, new text lands at the end of block 0 from the earlier stream. I'm parsing Claude API events myself with Resumable Messages (beta).*

Your accumulator is probably shared across responses. A turn can span several streamed responses, and each one starts at `index` 0, so index 0 in the resumed stream isn't a continuation of index 0 in the paused stream. Start a fresh accumulator for each response and feed it every delta, including those marked `"replayed": true`. This Python sketch collects text from one response's parsed events:

```python
texts = {}  # new for each response
for event in events:
    if event["type"] == "content_block_delta" and event["delta"]["type"] == "text_delta":
        i = event["index"]
        texts[i] = texts.get(i, "") + event["delta"]["text"]
```